A consultant belongs to two organizations and also uses an individual Claude plan. When one of those organizations, on Claude Enterprise, signs the consultant out, the sessions, trusted devices, and push-notification registrations disappear across all three, since the account owns them. The OAuth tokens for the second organization carry on, because token removal covers only the organization that sent the call. That call is the Admin API member sign-out, `POST /v1/organizations/users/{user_id}/sign_out`, currently in beta.